**Q: We've got an older Entra app registration lying around. Anything to watch for if I reuse it as the audience for Claude API federation?**

Check which token version it produces. The standard Azure setup for Workload Identity Federation with the Claude API assumes v2.0 tokens, which Microsoft Entra ID issues when the audience registration has `requestedAccessTokenVersion: 2`. An existing registration may emit v1.0 tokens, and those have different claim names and values.

Request a sample token, decode its payload, and read the `ver` claim. A value of `1.0` marks a v1.0 token, and `2.0` marks the version the standard setup expects. Do this before writing the Anthropic federation rule, the rule that matches token claims, so that it reflects the claims your token actually carries.